**Which optional headers can I send to the Get Review Case endpoint?**

*I'm writing a small wrapper around the Claude API call that reads a compliance review case, and I'd like to expose the right header options. What does it accept?*

The beta Get Review Case endpoint, `GET /v1/compliance/review/cases/{case_id}`, accepts two optional headers. The first is `anthropic-version`, a string; a curl request might set it with `-H 'anthropic-version: 2026-10-21'`. The second is `anthropic-beta`, an array of AnthropicBeta values. Both are marked optional, so your wrapper can treat them that way. Authentication is a separate matter: an Admin API key with the `read:compliance_review_cases` scope can call the endpoint, which returns Anthropic's record of flagged messages sent to your organization to review.